Priya maintains an internal deployment tool that Claude Code reaches through an MCP server. Partway through a task, the server stops to ask her something, a dialog pops up, and the work waits for her. She wants a script to decide which of these questions really need a person.

Claude Code's Elicitation hook fits. A hook is a handler that Claude Code runs automatically at a point in its lifecycle, and this one runs when an MCP server requests user input mid-task. It has four options: answer for the user, decline, cancel, or leave the request to the interactive dialog. For the first three, the hook exits 0 and prints a `hookSpecificOutput` object containing an `action`:

```json
{
  "hookSpecificOutput": {
    "hookEventName": "Elicitation",
    "action": "decline"
  }
}
```

The MCP server receives that answer, and Priya sees no dialog.